`anthropic.ThinkingConfigParamUnion` is the type of the `Thinking` field on `anthropic.MessageNewParams` in the Anthropic Go SDK for the Claude API. Its `OfAdaptive` variant selects adaptive thinking, where Claude decides when and how much to reason. The SDK ships no `ThinkingConfigParamOfAdaptive` helper, so the union is written as a struct literal and given the address of the variant.

```go
adaptive := anthropic.ThinkingConfigAdaptiveParam{Display: anthropic.ThinkingConfigAdaptiveDisplaySummarized}
params := anthropic.MessageNewParams{
    Model:     "claude-sonnet-5-6",
    MaxTokens: 16000,
    Thinking:  anthropic.ThinkingConfigParamUnion{OfAdaptive: &adaptive},
    Messages: []anthropic.MessageParam{
        anthropic.NewUserMessage(anthropic.NewTextBlock("Plan a three-step database migration.")),
    },
}
```